**`tool_reference` blocks and async tools**

`tool_reference` blocks are not allowed in the `content` of a running result (a `tool_result` with `"status": "running"`) or a late result (one sent afterward for the same call). That is the single way these results differ, on the Claude API, from the `content` rules for any `tool_result` block. A tool whose output includes `tool_reference` blocks has to finish first, and the application then sends those blocks in one final result that is also the call's first result.